**Does SEP-2322 ban task status notifications? Everything I've seen of its persistent flow is polling.**

They aren't banned. The persistent tool workflow in MCP proposal SEP-2322 (Multi Round-Trip Requests, created 2026-02-03) and its echo tool example show the client polling `tasks/get` to learn a task's status, such as `input_required` or `completed`. Neither makes use of Task Status Notifications, which are an optional part of MCP Tasks, but the SEP explicitly does not preclude using them.

Since SEP-2322 is kept as a historical record of the accepted design, check the current MCP specification for any changes made after it was finalized.